The knowledge-wiki quickstart, a Claude Managed Agents tutorial in anthropics/claude-quickstarts, has a one-time build cost that its README puts at about $19 on the benchmark's average. The particular run recorded in the notebook cost about $16. Using the benchmark's figures, the README says the wiki pays for itself after about 240 questions, measured against a larger model that searches the raw documents with no wiki. The notebook measures these costs on the user's own run as well.